Dynamic workflows keep intermediate results in script variables. In this Claude Code feature (v2.1.154 or later, bundled with `claude-agent-sdk` 0.2.90 and up), a JavaScript orchestration script spawns agents and holds what they return. The other Claude Agent SDK approaches store results in a context window instead: a single agent keeps them in Claude's context window, and subagents put theirs in the context window of the lead agent that spawned them.